Lucas has participant video working in his Windows training app, and now the instructors want to present their slides. He assumes that a shared screen will be one more tile on the same surface as the faces, and he checks before he writes the layout.

His assumption is wrong. In Custom UI mode of the Zoom Meeting SDK for Windows, where the app supplies the meeting window, screen share content gets its own SDK child HWND (window handle). It is created by `CreateShareRender()`, separately from the child window that `CreateVideoContainer()` creates for participant video, and it has a separate D3D (Direct3D) surface.

The Zoom plugin's Custom UI architecture page notes one extra duty for this surface: it requires `HandleWindowsMoveMsg()` for resync with DWM, the Desktop Window Manager. Lucas needs that call because a moved parent window can otherwise leave stale composition artifacts on the share.